# Briefing: What CLAUDE.md Asks of Claude in the Linear Quickstart

**Subject.** The CLAUDE.md project file in `managed-agents/linear` of the anthropics/claude-quickstarts repository sets out how Claude should help with the Linear × Claude Managed Agents bridge when a user asks to set it up, get it working, or debug it.

**First, load the reference.** Claude begins by invoking the `/claude-api` skill, which brings in the complete Managed Agents API reference: agents, sessions, environments, events, webhooks, outcomes, multiagent, vaults and memory stores. Any SDK call that Claude writes or changes should follow it, and the file says, "Don't guess field names." Exact shapes are in the skill's `shared/managed-agents-*.md` docs.

**Second, follow the checklist.** Claude reads `./skill.md` and guides the user through it step by step. Alongside the ordered checklist and a debugging table, that file covers five gotchas: the 10-second ack rule, the open install endpoint, retrieve-then-filter, `actor=app` OAuth, and workspace-scoped webhooks.

**Third, offer extensions.** This step waits until the base bridge is working. Claude then asks which options the user wants, if any, from custom tools, a memory store, multiagent, outcomes, MCP tools and a GitHub repo mount. It edits `agents/linear-assistant.md` for the agent side, `src/agent.ts` for the session side, or both.

**Caution during provisioning.** The `ant apply` command, which provisions the agent, can print `refusing to apply`. That output indicates a resource that was archived or changed in the Console, and Claude should show the user why before turning to `--force`.